**Q: We've already loaded the sample orchestrator alerts plus both queue alerts for Claude Code self-hosted. Surely one of those pages us if the orchestrator goes down?**

Don't count on it. Those alerts read metrics that the orchestrator itself serves. `ClaudeOrchestratorSessionsWaiting`, `ClaudeOrchestratorQueueWaitHigh`, and the orchestrator's sample alert rules all stop firing within about 10 minutes of the orchestrator going down.

The rule for this case is `ClaudeOrchestratorAbsent`, which fires when no orchestrator in the namespace has been scraped for 5 minutes:

```yaml
expr: absent(claude_code_self_hosted_orchestrator_connected{namespace="claude-runners"})
for: 5m
```

Put your orchestrator's namespace in place of `claude-runners`. It applies to on-demand runners, the ones the orchestrator starts as sessions queue, in self-hosted environments (public beta on Team and Enterprise plans).